Moving your own multi-agent system toward one agent loop, rather than trying the bundled support-desk example, changes where the tooling belongs. The Claude Code skill goes in the repository that holds your agent, and the kit's own repository is the wrong home for it. For guidance, read "Use it on your own system" in the kit's `README.md`. Claude gives this same direction when it follows the CLAUDE.md of Anthropic's single agent loop kit, found on GitHub at anthropics/single-agent-loop-kit.